Playing a pre-recorded video file into a Zoom meeting, feeding in AI-generated video or audio, applying custom video effects, injecting a screen capture, or playing audio to participants all rely on supplying your own media as a virtual camera or microphone. For Windows, the Zoom plugin covers this in its Meeting SDK skill, in the file `skills/meeting-sdk/windows/examples/send-raw-data.md`. The plugin is found at `partner-built/zoom-plugin` in the anthropics/knowledge-work-plugins repository on GitHub.